**Going back to a saved checkpoint later, in TypeScript**

After a TypeScript Claude Agent SDK stream completes, you can still restore files, provided you kept the session ID and your checkpoint UUIDs (one per prompt that started a turn). Start a second `query()` with `prompt: ""`, which only opens the connection, and with the original options `opts`, including `enableFileCheckpointing: true`, plus the session to resume. Inside its `for await` loop, call `await rewindQuery.rewindFiles(target.id)` and break.

```typescript
// During the first run
if ("session_id" in message && !sessionId) {
  sessionId = message.session_id;
}

// Later
const target = checkpoints[0]; // Pick any checkpoint
const rewindQuery = query({
  prompt: "",
  options: { ...opts, resume: sessionId }
});
for await (const msg of rewindQuery) {
  await rewindQuery.rewindFiles(target.id);
  break;
}
```